**Q: For reporting and research, where can Anthropic's Marketing plugin get its numbers? I'd like to know which data tool does what.**

Five of the plugin's ten MCP servers, the integrations that link it to outside tools, deal with data and research. HubSpot is for pulling campaign data, managing contacts and tracking marketing automation. Amplitude supplies product analytics and user behavior data for performance reporting. Ahrefs handles SEO keyword research, backlink analysis and site audits. Similarweb is for competitive traffic analysis and market benchmarking. Supermetrics pulls marketing data from multiple platforms for analytics and reporting.